**What each edit can do to a file**

Sorting the Claude API text editor commands by their effect on existing content shows where a handler needs safeguards. Claude names the action in `tool_use.input.command`, and your code carries it out. Every one of the four commands includes a `path`, which is untrusted model output. Confirm that it stays inside the project root before doing anything described below.

**Reads only: `view`.** The handler returns the contents of a file or a listing of a directory. An optional `view_range` may come with the `path`.

**Adds: `insert`.** The handler places `insert_text` after the line numbered `insert_line`. To put a title at the very top of a document, the input uses `0`, which means the beginning of the file:

```json
{"command": "insert", "path": "menu.md", "insert_line": 0, "insert_text": "# Spring menu\n"}
```

**Changes one spot: `str_replace`.** The inputs are `path`, `old_str` and `new_str`, and the edit is valid only when `old_str` occurs exactly once. If "soup" appears three times in `menu.md`, or never, the handler does not choose a target. It answers with a `tool_result` that holds the error text and `"is_error": true`, which lets Claude recover.

**Replaces everything: `create`.** The handler writes `file_text` to `path`. For a new file that is simple creation. For a file that already exists, the old content is overwritten, so the handler makes a backup first.